Three small services behind a bike-share operator's support desk, one each in Python, PHP and Ruby, list Claude models with a beta name attached. All were upgraded to SDKs for Claude API version `2026-10-21` on the same day. Two crashed, and the team assumed that the third was fine.

The non-beta Models `list` and `retrieve` methods no longer take `betas`, and a leftover argument shows up differently in each language:

- Python raises a `TypeError`, and a type checker flags the call.
- PHP throws `Error: Unknown named parameter $betas`.
- Ruby raises nothing, but the `anthropic-beta` header is no longer set.

The quiet Ruby service is broken too, so search its code for `betas:` on `client.models`. All three need the beta namespace: `client.beta.models` in Python and Ruby, and `$client->beta->models` in PHP.